**Q: Strict tools vs. structured outputs on Claude: same ZDR treatment or different?**

The same. Strict tool use, which you turn on by setting `strict: true` on a tool, runs on the same grammar pipeline as structured outputs, the Claude Platform feature that makes Claude's response follow a JSON schema. Because the pipeline is shared, the "qualified" Zero Data Retention (ZDR) terms of structured outputs cover strict tool use too.

In practice, your prompts and Claude's outputs are not stored. The one thing kept is the JSON schema, which is cached for up to 24 hours since it was last used. One further condition carries over as well: restrictions apply to Covered Models.